GitLab CI/CD has a Claude integration for GitLab pipelines, and that integration is self-hosted. It is separate from Code Review for Claude Code, which is the Team and Enterprise plan feature that analyzes GitHub pull requests and posts findings as inline comments on the lines of code where it found issues.